Truck drivers text a warehouse to reserve a loading-dock slot, and the developer behind the service cannot tell which of Claude's replies should go back to the driver's phone. One booking seems to need two round trips.

That sequence is how a single tool call works in the Claude Messages API, and each response's `stop_reason` field marks the stage. With `claude-opus-5-6` and the Python SDK, the first response stops with `"tool_use"`: Claude has asked the app to run a tool (a function the developer described) and is waiting for its output. The app books the slot and sends the result in a second request. That follow-up response stops with `"end_turn"` and carries natural language meant for the driver.

```python
print(f"stop_reason: {response.stop_reason}")  # first response: tool_use
print(f"stop_reason: {followup.stop_reason}")  # after the result is sent: end_turn
```